**A huge context that looks almost empty in the metrics**

A research assistant built on the Claude API keeps 100,000 tokens of reference material in the prompt cache, and a user adds a 50-token message after the cache breakpoint. All 100,050 tokens are processed, so nothing has been dropped. The reference material comes from an existing cache entry and is recorded as 100,000 in `cache_read_input_tokens`. No new entry is created, which leaves `cache_creation_input_tokens` at 0. The short message alone lands in `input_tokens`, so a value of 50 there is a sign of prompt caching doing its job.